`ANTHROPIC_ORGANIZATION_ID`, `ANTHROPIC_FEDERATION_RULE_ID` and an identity token variable point the Anthropic SDKs and the `ant` CLI at an `org:admin` federation rule for Admin API access. The JWT arrives through `ANTHROPIC_IDENTITY_TOKEN_FILE` or `ANTHROPIC_IDENTITY_TOKEN`, and `ANTHROPIC_SERVICE_ACCOUNT_ID` is optional. With these set, the client is constructed with no arguments; it exchanges the token itself and refreshes before expiry. By default a JWT with a `jti` claim is accepted once, so a fresh one precedes each process and refresh.

```bash
export ANTHROPIC_FEDERATION_RULE_ID=fdrl_...
export ANTHROPIC_ORGANIZATION_ID=<org-uuid>
export ANTHROPIC_SERVICE_ACCOUNT_ID=svac_...       # optional
export ANTHROPIC_IDENTITY_TOKEN_FILE=/path/to/jwt  # or ANTHROPIC_IDENTITY_TOKEN
```